**Regatta results emailed without their attachment**

A sailing club's scoring tool asks an agent on a self-hosted Claude Managed Agents server to write a results sheet. It emails skippers as soon as the session goes idle, and now and then the sheet isn't there to attach.

Idle is the wrong trigger, because a session can go idle before the server has stored its outputs. The server sends a `session.files_synced` event when it finishes copying a turn's outputs, and the email step should wait for that.

Three conditions come with the event:

- It is in preview and subject to change.
- It requires the `self-hosted-files-2026-12-09` beta in the `anthropic-beta` header.
- It doesn't arrive if the turn changed no outputs, such as a turn where the agent only answers a question about a handicap.

Because of the last condition, the wait needs a time limit, such as 5 minutes.